Renjie Li, Engineering Lead for Cresta Conductor, explained how Cresta came to the Claude Agent SDK: "We used Claude Code internally as a dev tool because it was very effective at the software development aspects of building an agent." Li said the SDK "gave us a way to use that same agentic development harness programmatically." In Conductor, Cresta's agent builder, the team connected that harness with Cresta's conversation intelligence, customer experience (CX) expertise, evaluations, and runtime.